To get a summary, status update or note from a Claude conversation to colleagues, a user does not need to leave the chat. The user can direct it to one teammate or to everyone on the team, and those people are notified when it arrives in their inbox. The inbox in question belongs to Jetpost, and this capability appears under "Message your team" in the Jetpost plugin's Claude marketplace listing.